**Optional headers when reading a service account's membership**

A Claude API request for a service account's membership in a workspace can carry a version string, an array of AnthropicBeta values, both, or neither, because each is optional on this route. The string, such as `2026-10-21`, goes in the `anthropic-version` header. The array goes in the `anthropic-beta` header. The endpoint that accepts this pair is Get Service Account Workspace Member, found among the beta organization endpoints at `GET /v1/organizations/workspaces/{workspace_id}/service_accounts/{service_account_id}`.